A log analysis agent ran its shell commands without pausing on the Claude API. After the team moved it to Amazon Bedrock with the same tool list, some commands started waiting for approval. Nobody had ever configured approval rules.

The change comes from the default permission policies of Claude Managed Agents (beta). A permission policy controls when an enabled tool runs. On the Claude API, the agent toolset defaults to `always_allow`, which runs calls unchecked, and MCP toolsets default to `always_ask`, which holds every call for approval.

Amazon Bedrock fills the gap differently. When a request sends an agent toolset or MCP toolset with no policy, that toolset gets `auto`, under which the server allows, denies or asks. Where `auto` isn't available, it gets `always_ask`. The team should send a policy with each toolset, and handle calls whose `evaluated_permission` is `ask` by sending `user.tool_confirmation` events.